**Keeping a warm prompt cache from skewing a comparison**

When several agent configurations are evaluated for cost on the Claude API, a trial should not benefit from prompt cache entries left by an earlier one. Each trial needs to start from a reset cache. The August 9, 2026 Claude Cookbook cost optimization guide achieves this by changing the first line of the system prompt once per trial, while all tasks within the trial share that line. The line contains a nonce, a unique number taken from `time.time_ns()` in Python.

```python
nonce = time.time_ns()  # once per trial
system = f"[trial {nonce}]\n\n" + SYSTEM_PROMPT
```